To state what it supports, a Model Context Protocol (MCP) server can name tools to call, resources to read, prompt templates, argument autocompletion, log messages, optional extensions and experimental features. In protocol version 2026-07-28 these correspond to the keys `tools`, `resources`, `prompts`, `completions`, `logging`, `extensions` and `experimental`. None of them is required, and `logging` is deprecated as of that version. A server that needs something beyond these known keys is free to define further capabilities, because the set stays open. The type that holds all of this is `ServerCapabilities`, which belongs to the `server/discover` part of the schema.